A project in Claude Cowork can be created from a working folder, which is the folder on the user's machine that Claude reads files from and writes results to. Doing so keeps notes, instructions and memory attached. The step suits someone who researches sales accounts regularly and keeps material such as call notes and filings in that folder.